An executive assistant at a veterans' services nonprofit is setting renewal reminders and has to decide how far ahead they should fire. A week feels reasonable to him.

The grant-rfp-writer skill in Anthropic's Small Business plugin asks for much more. It says to put each expiry on the calendar with at least 60 days of lead time. The rule covers the fields in the organization profile that need watching: SAM.gov registration, state charity registrations, insurance certificates, the most recent audit, and certifications such as 8(a) and HUBZone.

The reason is that these fields silently disqualify a submission when nobody watches them. The skill warns that an expired SAM registration discovered on submission day has ended otherwise-winning bids, and it notes that lapses in the annual SAM.gov renewal are common. His reminders should therefore land 60 days or more before each date.